**When custom messages fail between different Zoom SDK platforms**

A custom message sent from one Zoom Video SDK platform to another, such as from a Linux native client to a Web client, may not arrive. Mismatched versions or timing problems between the platforms are the explanation offered by the Zoom plugin in Anthropic's knowledge-work-plugins repository, in its Web guide to the command channel, the best-effort messaging path within a session. To cope, the guide advises giving the app a second route to the data by having it poll a server. It calls this remedy a server-side polling fallback.